**Q: I saw a demo that scored animals on "cute" and "big" to explain how models like Claude represent meaning. Who picks those categories in a real model? Is there an actual cuteness axis?**

Nobody labels them, and no axis is explicitly named "cuteness." An embedding is the multi-dimensional score assigned to each token, or chunk of text, and the named axes in that kind of demo are a simplification. In a real LLM embedding, the thousands of dimensions carry no labels. The model invents or discovers them during training, and a single dimension may mean something that has no good human word. Cuteness is in there somewhere, just not under that name. Decoding what the dimensions mean is one focus of interpretability research.